# Troubleshooting: surprising numbers from `retrieve_advanced`

These entries apply to `retrieve_advanced`, the Python hybrid search function in the Claude Cookbook guide "Enhancing RAG with contextual retrieval" (September 13, 2024). It merges a semantic (embedding) ranking and an Elasticsearch BM25 keyword ranking.

**The top result always has `score` 1.0, the second 0.5.**
This is expected. Once chunks are ordered by fused score, highest first, the function discards the weighted sums:

```python
for index, chunk_id in enumerate(sorted_chunk_ids):
    chunk_id_to_score[chunk_id] = 1 / (index + 1)
```

Read the returned `score` as final rank only. The first `k` chunks of that order are returned.

**A very high BM25 score did not give a chunk a large lead.**
Fusion ignores raw BM25 scores and raw similarities. A chunk earns `semantic_weight * (1 / (index + 1))` from its place in the semantic list and `bm25_weight * (1 / (index + 1))` from its place in the BM25 list, and only from lists that contain it.

**Two chunks tied, and the order looks arbitrary.**
The sort key continues with `doc_id` and `original_index`:

```python
sorted_chunk_ids = sorted(
    chunk_id_to_score.keys(), key=lambda x: (chunk_id_to_score[x], x[0], x[1]), reverse=True
)
```

**The counts contain halves, such as 3.5.**
`semantic_count` and `bm25_count` measure each retriever's contribution. A result that one method found alone adds 1 to that method. A result that both found is split, 0.5 each. Five results made up of two semantic-only chunks and three shared chunks yield 3.5 and 1.5.

**The return value is not a list of results.**
Three values come back, so unpack them:

```python
final_results, semantic_count, bm25_count = retrieve_advanced(query, db, es_bm25, k)
```

Each item in `final_results` has `chunk`, `score`, `from_semantic` and `from_bm25`. The two flags show which retriever surfaced that chunk.